Suppose a streamed Claude API response is midway through a tool call, with the tool-use block not yet closed, when a refusal occurs. No other model takes over at that point, even if the request set `fallbacks`. Your own code must retry the request and redeem the fallback credit. This timing is one of the cases that the server-side fallback beta leaves to the client.